**`docker compose ls -a` lists two projects from the same folder on the Claude Enterprise MCP tunnel host I'm retiring. Does one stop command cover both?**

Each project needs its own run. Start in the departing install's deployment directory with the command that stops the tunnel client and removes the containers:

```bash
docker compose stop tunnel-client && docker compose down
```

For every other project from that directory, repeat it with `-p <name>` placed after both uses of `docker compose`:

```bash
docker compose -p <name> stop tunnel-client && docker compose -p <name> down
```

One more task sits outside Docker Compose. If the host's schedule has a daily renewal for this install, remove it as part of stopping the install.